A developer moves a marketing-copy generator from the Messages API to Claude Managed Agents and reuses his streaming accumulator. No text appears, and the code waits forever for a block to be marked finished.

Event deltas (beta), the Managed Agents feature for live response previews, deliberately use a wire format different from Messages API streaming. Old accumulator code does not carry over unchanged. The differences are:

- A previewed `agent.message` gets one `event_start`, then only `event_delta` events.
- Individual content blocks have no start or stop events.
- The previewed event itself has no stop event.
- The delta type is `content_delta`, not `content_block_delta`.

He changes the type check to `content_delta` and creates a block entry when the first delta for an `index` shows up. To finish a preview, he waits for the buffered `agent.message`, or closes it on `span.model_request_end`.